**Q: I assume the Nimble plugin for Claude starts empty, and I have to build an extractor for every site before I get structured data. Is that how it works?**

No. The Nimble plugin comes with pre-built agents that cover 50+ popular websites, so structured data extraction on those sites is available out of the box, without building anything first. As for how it does the work, the toolkit connects to Nimble's cloud infrastructure through two routes: MCP and the Nimble CLI, which is Nimble's command-line tool. For the 50+ sites that are covered, the ready-made agents are the starting point.